The Model Context Protocol (MCP) and direct tool use share one trait: in both, Claude uses tools, which are functions it calls to complete tasks. They differ in authorship. Direct tool use requires the developer to author every tool schema and function. MCP Servers provide those schemas and functions already defined, which dramatically reduces the development work on the developer's end.